**My Claude Science analysis needs more memory than it's getting on my PC. Can I give it more RAM and cores?**

Yes. On a Mac or Windows PC, Claude Science code runs by default in a virtual machine with memory and processor limits, and you can raise both in the Claude desktop app:

1. Open a chat that uses your computer.
2. Select the computer icon (**Compute**) at the top right.
3. Under **Remote compute**, select your computer.
4. Choose a **Memory limit** and a **Processor limit**.
5. Restart the app.

If the job needs more than those limits allow, connect a server, lab machine, or cluster to Claude Science, which is the option best suited to large or long-running jobs.